# Review notes on a draft Claude Cowork rollout plan

**Draft, step 1:** "Install the Claude Desktop app everywhere now and finish connectors later."

*Comment:* Reverse the order. Claude Cowork should be deployed only once identity, access and connectors (the links to tools such as Slack or Google Workspace) are all confirmed working.

**Draft, step 2:** "Send Windows users the .exe."

*Comment:* Use the MSIX installer on Windows. Letting users self-install is acceptable, and so is pushing the installer through an MDM (mobile device management) tool, but the .exe is the wrong package.

**Draft, step 3:** "Open the pilot as soon as the app is installed."

*Comment:* Four confirmations are missing. Before the pilot group gets access, make sure that one user has finished a real task end-to-end, that the OTEL (OpenTelemetry) dashboards are live and receiving data, and that a support channel is live with documented escalation paths. If a plugin marketplace applies to this organization, it should be seeded with at least the Anthropic plugins relevant to the pilot teams.

**Draft, step 4:** "Announce Cowork as another place to chat with Claude."

*Comment:* This sets the wrong expectation. Chatting is collaboration, with prompts going back and forth until an answer emerges. In Cowork people delegate: they describe the task, hand over context and tools, define what good looks like, and come back when the work is finished. Rewrite the announcement around that model.